Nadia finally got a tricky parsing function to pass its tests, but it is now long and hard to follow, and she is afraid that tidying it will change what it does. The PR Review Toolkit plugin, available in the Claude plugin marketplace, has an agent for this situation called Code Simplifier. It suggests clarity improvements while preserving the code's functionality, so its suggestions aim to make the function easier to read without altering its behavior. Simplification opportunities are its one area of focus among the plugin's six agents. Nadia can ask for help making the function clearer, since the toolkit's agents activate according to what the user requests.